**We're mapping roles for our platform team. How are the environment permissions split across the predefined roles on Claude Models on Google Cloud (Anthropic managed)?**

There are seven Google Cloud IAM permissions for environments. `roles/claude.admin` and `roles/claude.user` have all of them, and `roles/claude.viewer` has the two read-only ones.

| Permission | Admin | User | Viewer |
| --- | --- | --- | --- |
| `environments.create` | Yes | Yes | No |
| `environments.get` | Yes | Yes | Yes |
| `environments.list` | Yes | Yes | Yes |
| `environments.update` | Yes | Yes | No |
| `environments.archive` | Yes | Yes | No |
| `environments.delete` | Yes | Yes | No |
| `environments.processWork` | Yes | Yes | No |

The least obvious entry, `environments.processWork`, is for self-hosted sandbox workers, which poll an environment for work items and act on them. Roles are granted on the Google Cloud project.